**Rendering a checklist from TodoWrite**

*I want to draw a live checklist from `TodoWrite` calls in the Python Agent SDK and highlight what changed. What data is there to work with?*

The input is a `todos` list. Every item carries `content` (the task description), `status`, and `activeForm` (the description in active form). Status is one of `"pending"`, `"in_progress"`, or `"completed"`. The output gives you `oldTodos` and `newTodos`, the list before and after the update, with those same three fields per item, so comparing them shows the change.

```python
{"todos": [{"content": "Run tests", "status": "in_progress", "activeForm": "Running tests"}]}
```

Claude Code provides `TodoWrite` when `CLAUDE_CODE_ENABLE_TASKS=0` is set. From v2.1.268, models other than Claude Opus 4.7, Sonnet 4.6, Haiku 4.5, and earlier ones also require opting in.